Rafael has to present customer feedback findings to his company's executives on Thursday. Claude sorted several hundred comments into themes for him and produced a workbook, and he expects someone to ask how he knows the sorting is right.

The theme classification tab in a feedback analysis workbook created by Claude is there for this check. It shows which pieces of feedback were tagged with which themes, so Rafael can audit Claude's work himself.

Before the meeting he opens the tab and reads through the tagged comments. He looks for anything miscategorized, such as a billing complaint filed under onboarding, and notes edge cases that don't fit a theme neatly. The tab serves as his validation layer, the step between Claude's analysis and presenting the findings to stakeholders.